**Where an AWS session token goes with a secret reference**

When an AWS credential includes a session token and you keep its secret on Claude Code's self-hosted Agent Proxy, the token has only one place to go. The credential saved on claude.ai keeps no session token once it contains a secret reference, meaning an id that names a secrets file entry. Put the token in the stored value as `session_token`, next to `access_key_id` and `secret_access_key`, all in JSON on a single line. Leave `session_token` out when there is none. That one-line JSON is the format of an AWS SigV4 secret value.